Bogdan looks after developer laptops and pins tool versions for months at a time. His engineers depend on Claude Code running long tasks without stopping for approval, and he is drawing up the maintenance calendar for early 2027.

One date belongs on it. The engineers use auto mode, the permission mode where a classifier reviews actions in place of routine prompts. Keeping it working from February 16, 2027 takes two steps. First, update Claude Code to v2.1.345 or later. Second, check that sessions use server-side classifier review, in which Claude Code asks the server to check the actions sent for review.

If either step is missed, engineers can see a permission prompt or a denial for actions that auto mode would check. Bogdan should raise his pinned version and verify server-side review before that date.